**Q: I'm new to test-driven development. In the authentication example in Anthropic's guide "Scaling agentic coding across your organization", am I right that the "green phase" is where you rerun the tests and they should pass?**

Yes. The test-driven development example in the guide's appendix (Chapter 08) labels Step 4 "Run tests again (green phase)". By then Claude Code has written the tests for a user authentication system, an earlier run has failed because no implementation existed, and Claude Code has generated the `AuthSystem` class in Step 3. The developer reruns the same command as before:

```
pytest tests/test_auth_system.py -v

# Expected output: All tests pass!
```

The expected result of Step 4 is that every test in `tests/test_auth_system.py` passes against the new implementation.